A spend limit in Claude Enterprise involves a trade-off in its amount. A lower limit keeps spend close to plan, and it can pause members partway through work they rely on Claude for. A higher limit keeps work moving, and it lets spend build before the admin has looked at what it is going toward. Usage can go slightly over a limit before it pauses. The organization's usage and spend data should guide the amount chosen for each group.